A construction-bid estimator runs on Microsoft Foundry today, and a new client wants it on Amazon Bedrock. Its developer asks whether retries after a refusal can still be credited for cached input there.

They can. Fallback credit is in beta, with header `fallback-credit-2026-07-01`, on the Claude API, Claude Platform on AWS, Microsoft Foundry, Amazon Bedrock, Amazon Bedrock (bedrock-runtime), and Claude Models on Google Cloud in both its Anthropic managed and Google managed forms.

One detail changes in the move. Amazon Bedrock and Claude Models on Google Cloud (Google managed) have no workspaces, so the token that a refusal returns is bound to the caller identity. The retry should use the same credentials as the refused request. Tokens also don't cross platforms: one from Foundry sent to Bedrock returns `fallback_credit_token: was issued on a different platform`.